When Claude writes to a user's ClickFunnels data, two things hold for every such action: it goes through the ClickFunnels V2 API, and it runs with the user's own permissions. This is how writes are handled by the ClickFunnels connector, which is listed in the Claude marketplace and lets Claude view, create and update records in a ClickFunnels account.